Only the branch on your Git host shows whether an agent's push landed, so look there before you count the changes as stored or ask teammates to review them. The server log of self-hosted Claude Managed Agents is not a substitute for this check. A host can reject a push while the server's `git push ref` line still reports an `outcome` of `ok`.